During a planning offsite, Leila, a VP of engineering at a travel company, hears a worried question from a team lead: if agents write the tests, review the code and watch production, who answers for a bad call?

Claude Academy's AI-native SDLC playbook gives a direct answer. In the AI-native software development lifecycle (SDLC) supported by Claude, humans remain accountable for every decision that requires judgment. Much of the work shifts: Claude synthesizes pain points during planning, AI generates tests and code, layers of agentic review examine changes, and agents monitor live deployments. Accountability for judgment calls does not shift along with it. The Deploy stage shows the human role concretely, since human review is reserved for regulated and critical code. Leila can tell the team lead that the judgment calls, and the responsibility for them, stay with people.